**Users can connect plugins halfway through a chat in our Opus 5.5 app, which adds tools. That isn't rewriting history, is it?**

For the Claude API's preserved-thinking check, it is. On Opus 5.5 and later, the `signature` on a `thinking` block records more than the preceding messages: it also covers the set of `tools` and the top-level `system` prompt. When a plugin connects and the tool list grows, the record that the API recomputes from your request no longer matches, and you lose reasoning (`drop_block`) or the request fails (`error`).

Watch the system prompt for the same reason. If your app re-renders it between requests and the text changes, that breaks the match just as editing a message would. Merely reordering the `tools` array is not treated as an edit.